An unfamiliar identifier next to a freshly linked Google Cloud project isn't a sign that you linked the wrong one. Anthropic's Verification Portal asks for one identifier during setup and displays another afterward. What you entered was the project ID, which is the value the portal requires for linking. What appears in the portal's listing is the project number, so compare the entry against that number when you check your linked accounts.